ERP Pre-Sync (`PRE_SYNC_JOURNAL`) is a TRES Finance report that the tres-report-analyzer playbook, in the TRES Finance plugin for Claude Code, covers on two tabs. On the Chart of Accounts Summary tab, Claude lists all accounts with their debit and credit totals and verifies that debits equal credits. On raw_data, it breaks down Configuration Status into Ready, Missing Account, Missing Fiat Value and other statuses, lists every "Missing Account" transaction, counts transactions without fiat values, and flags duplicate journal entries, where one TX Hash appears multiple times with the same account.